**`context_management` for removing old tool results (beta)**

The `context_management` request field turns on context editing in the Claude API. To clear old tool results later in a conversation, include an edit whose type is `clear_tool_uses_20250919` and send the beta header `context-management-2025-06-27`. Images contained in those results are cleared along with them. Use it in place of editing history in application code, because on models with preserved thinking, code that clears something it already sent makes the thinking after it invalid.